An analyst wants her Claude Code helper to pull totals from the finance team's reporting server. The MCP server is connected, she listed `mcp__reports` as the subagent's only tool, and Claude Code still says "Agent would be spawned with zero tools".

The entry must carry the server's whole name as its tool names spell it. One of the server's tools is called `mcp__reports__v2__get_totals`, so the server's name is `reports__v2`. The pattern is `mcp__`, then the whole name, then `__*`, which gives this entry for the subagent's `tools` list:

```text
mcp__reports__v2__*
```

Her shorter `mcp__reports` names a different server, one called `reports`. With that entry the subagent receives none of the `reports__v2` tools, and because it was her only entry, the list resolved to nothing.